**How to Check a Canopy Build Against Its Interaction Requirements**

Canopy is the JIRA-like app specified in `prompts/canopy/BUILD_PLAN.md`, part of Anthropic's archived repository anthropics/riv2025-long-horizon-coding-agent-demo. These steps compare a built interface with behavior that the plan requires.

1. **Open the create-issue modal.** It should measure 500px across, with focus already in the summary field. Confirm that the type dropdown contains Story, Bug, Task and Sub-task, that priority starts at Medium and that a "Create another" checkbox is present.
2. **Submit with Cmd+Enter.** The summary is required, so an empty one should give an inline error.
3. **Open an issue.** Expect a 680px panel sliding in from the right, or a modal overlay on a smaller screen. Look for an editable summary and a status dropdown.
4. **Edit the description.** The markdown editor needs a preview toggle and should auto-save on blur, meaning when focus leaves the field.
5. **Inspect the Activity section.** The tabs are All, Comments and History, and @ mentions should autocomplete user names.
6. **Try the panel's shortcuts.** E edits the summary, M assigns the issue to you, A opens the assignee dropdown, L opens labels, P opens priority, C focuses the comment input and Escape closes the panel.
7. **Set a WIP limit on a Kanban column.** A WIP limit caps work in progress. The column header, which already shows the name and issue count, should display an indicator that turns red once the limit is exceeded.
8. **Run the remaining column actions.** Add an issue at the top or bottom, click the name to edit it, clear done items (which archives them) and delete the column, which must ask for confirmation.